The audit checklist in Anthropic's eval-audit-and-sweep skill (cwc-workshops GitHub repository) contains a check called "Grader is versioned with the tasks." It asks Claude to confirm that three things are versioned alongside an eval's task set: the grader prompt, the rubric and any normalisation code. The checklist's reason is that a grader change breaks comparability between earlier and later scores. Where the eval reports trends over time, it adds that every data point should record the grader version that produced it.